A disk image, setup script, or profile template can carry the application-data directory of Claude Desktop on third-party (3P) to another device or OS user account while leaving behind the secure storage that encrypted the saved API key. Windows profile changes have the same effect: a rebuilt profile, a profile that roams without the user's DPAPI keys, or a local account whose password an administrator reset. In each case the app can't decrypt the key. The remedy has two steps: the user types the key again in the in-app configuration window and then restarts the app.